Priya leads a small engineering team, and a colleague has suggested a plugin that would let their AI agent remember things between sessions. Before anyone adds it, she wants to know who built it and whether anyone has checked that the developer is who they say they are.

The plugin is MCP Memory, and its listing in the Claude marketplace on claude.com answers both questions. The maker is Mnemoverse, with the contact address hello@mnemoverse.com. The developer tier is shown as Verified. The marketplace explains that label this way: "Verified plugins come from developers whose identity Anthropic has verified." For Priya, that means Anthropic has confirmed Mnemoverse's identity. If she has further questions about MCP Memory, she can write to Mnemoverse at hello@mnemoverse.com.